# Design note: the security model of MCP tunnels on Claude Platform

MCP tunnels on Claude Platform (research preview, Claude API) send requests from Anthropic to private Model Context Protocol (MCP) servers across Cloudflare's network. Every request is covered by three independent layers, each aimed at a different threat.

| Layer | Where it applies | Threat it addresses |
| --- | --- | --- |
| Outer mTLS with IP validation | Between Anthropic and the transport provider | Unauthorized clients reaching the tunnel |
| Inner TLS | From Anthropic's back end to your proxy | The transport provider or any network intermediary inspecting payloads |
| OAuth | On each MCP server | Authenticated tunnel traffic using MCP tools without authorization |

**Why Cloudflare cannot read payloads.** The proxy is Anthropic's routing component, but it runs inside your network, and inner TLS ends there. The certificate used to terminate it is held by you alone. Cloudflare therefore moves request and response bodies without being able to read them.

**Why there is no unencrypted period.** Anthropic holds off connecting to a tunnel until a certificate authority (CA) certificate has been registered. As a result, payloads are encrypted every time they traverse Cloudflare's network.

**What Cloudflare still gets.** Payload encryption does not hide everything. Cloudflare receives connection metadata, and a design description should say so explicitly.

**How the CA gets registered.** Under programmatic access, the recommended way for the stack to authenticate to the Tunnels API, the stack generates and registers the CA certificate automatically. It also mints short-lived API tokens from your identity provider and fetches the tunnel token. This depends on Workload Identity Federation, which you set up when creating the tunnel.